An unchanged git SHA does not mean a legal skill's bundled references are still current, so an out-of-date verification is enough on its own to prompt re-verification by the auto-updater in Anthropic's legal-builder-hub plugin (claude-for-legal repository). Users are also warned ahead of execution when the period the author vouched for has run out. That pre-run check is done by the skill-installer, which compares the `last_verified` date in a skill's `SKILL.md` frontmatter with the `freshness_window` declared there.